A user who wants custom guardrails on Claude's behavior, but does not want to write code for them, can define those guardrails in simple markdown files. The plugin that works this way is Hookify. In the Claude marketplace it appears in the Claude settings category, and its developer tier is Verified, the tier for developers whose identity Anthropic has verified.